**My cost spreadsheet has Claude Sonnet 5.5 cache reads at $0.20 per million tokens. Is that right, and what else differs from Claude Sonnet 5 pricing?**

That cell is out of date. $0.20 USD per million tokens was the launch price for Claude Sonnet 5.5 cache reads, and the price is now $0.10 USD per million tokens. A cache read is prompt content served from the prompt cache on a later request. Cache reads are also the only pricing difference between the two models: on Claude Sonnet 5.5 they cost half as much as on Claude Sonnet 5, and everything else is charged the same. The price of a cache read differs by model, so apply the $0.10 USD figure to the Claude Sonnet 5.5 row only.